An on-call engineer at an online retailer wants to be paged when Claude stops consulting the company's prompt-screening service. His stopgap is a script that alarms when traffic goes quiet, which also fires every night.

Inference hooks, the Claude Enterprise feature that asks your AI security server for allow or deny verdicts, report this event directly. When sustained server failures trip the circuit breaker and enforcement stops, administrators are notified in the claude.ai notification center. The trip is also written to the organization's Activity Feed as an `inference_hooks_circuit_breaker_tripped` activity.

He can alert on that activity from monitoring that already ingests the feed, such as a SIEM. Expect one activity for each trip, not one for each affected request. Recording happens only if the Compliance API is enabled for the organization, so that has to be set up first.